Copying a pattern from one line to the next seemed safe to a developer writing a hiking-route generator in Rust. One set of parameters was made by passing a name straight to a constructor, so he expected the parameters for the Claude agent to begin the same way.

The two create-params types of Claude Managed Agents (beta) are built differently in the Rust SDK. `EnvironmentCreateParams::new(...)` takes the name directly. `AgentCreateParams` starts from a builder that receives the name and model, and the system prompt and tools are chained after `.build()`:

```rust
// config: BetaCloudConfigParams; toolset: the agent toolset params
let env_params = EnvironmentCreateParams::new("my-dev-env").config(config);

let agent_params = AgentCreateParams::builder()
    .name("Coding Assistant")
    .model("claude-opus-5-6")
    .build()
    .system("You are a helpful coding assistant.")
    .add_tool(toolset);
```

The position of `.build()` is the detail to copy: `.name(...)` and `.model(...)` come before it, `.system(...)` and `.add_tool(...)` after.